# FAQ: Availability and State in Claude Managed Agents

**Is Managed Agents generally available?**
No. It is a beta feature, and its beta header is `managed-agents-2026-04-01`.

**Which platforms offer it?**
Four, each in beta: the Claude API, Claude Platform on AWS, Amazon Bedrock, and Claude Models on Google Cloud (Anthropic managed).

**What persists after an agent finishes its work?**
Sessions are stateful resources. A session's history remains on Anthropic's servers until you delete that session.

**Does zero data retention (ZDR) apply?**
Managed Agents is not ZDR eligible, since transcripts persist until deletion. The one exception is self-hosted Managed Agents under Legacy ZDR.

**What limits the stored history?**
The API keys for the workspace, the Developer and Admin roles in the Claude Console, and deletion of the session.

**Is the history stored in the sandbox, next to the agent's files?**
It is not. The sandbox is where `bash` and the file tools run. Session history is deliberately held outside it, along with the agent loop and vault secrets.

**Can one session see files that another session created?**
In a cloud environment it cannot. Each session runs in an isolated Linux container that belongs to it alone, and filesystem state is not shared.

**Is there any state that sessions do share?**
Yes. A memory store is shared by every session that attaches it. When two sessions should have nothing in common, check that they are not attached to the same store, because separate containers do not separate a shared memory store.